**Deleting from a mounted drive with Claude Code**

`rm /Volumes/USB/build/*` has no recursive flag, yet Claude Code takes it as removing `/Volumes/USB/build` itself, because the target ends in `/*`. That command and any recursive `rm` on a covered path shape, for instance `/Volumes/USB/build` or WSL's `/mnt/c`, trigger the same safeguard on macOS, Linux and WSL. You'll see the reason `Dangerous rm operation on mounted drive path: <path>`. Claude Code calls this safeguard the mounted drive prompt.